# Review: Two Draft Applications for MCP Community Roles

These comments check two fictional drafts against SEP-2148, the contributor ladder of the Model Context Protocol (MCP) project, created 2026-01-15 with Final status.

## Draft 1: Tomás, for Interest Group (IG) Facilitator

> "I am a Member. My work is tutorials, API documentation updates and bug triage. One Core Maintainer supports the group."

**Contributions.** Keep them in. User guides and tutorials, API documentation, architecture documentation and keeping content current all fall under the documentation pathway. Bug triage and reproduction belongs to quality and security, together with security review and analysis, test coverage improvement and release validation.

**Sponsorship.** This falls short. The group and its leadership need at least two Core Maintainers or one Lead Maintainer as sponsors. The same rule covers Working Group (WG) Leads.

**Missing points.** Member status meets the minimum. Add evidence of sustained engagement with the group's scope, of facilitation and communication skills, and of representing multiple perspectives fairly.

## Draft 2: Mei, for Community Moderator

> "I answer questions on Discord and onboard newcomers. I am not yet a Member. A Core Maintainer will sponsor me."

**Contributions.** Both activities are community building, a pathway that also includes support in GitHub discussions, working group facilitation, and organizing events or representing the project at them.

**Sponsorship.** One Core Maintainer or Lead Maintainer is sufficient here.

**Blocking issue.** Moderators need at least Member status, so that step comes first.

**Missing points.** The role is devoted to moderation and Code of Conduct enforcement rather than technical contribution. Show good judgment and composure, an understanding of the MCP Code of Conduct and community guidelines, and discretion and fairness in sensitive situations.